# Choosing how to test a lazy-auth MCP server: curl, Claude Code or a Claude conversation

A lazy-auth MCP server serves public tools without sign-in and asks for OAuth only on protected tools. Three test methods suit three different questions.

**To see raw HTTP status and headers, use curl.** Send a `tools/call` without an `Authorization` header, with `-i` to show the status line:

```bash
curl -si http://localhost:3000/mcp \
  -H 'Content-Type: application/json' \
  -H 'Accept: application/json, text/event-stream' \
  -d '{"jsonrpc":"2.0","id":1,"method":"tools/call","params":{"name":"list_products","arguments":{}}}'
```

For a public tool like `list_products`, a correct server returns `200 OK` with the JSON-RPC result and omits `WWW-Authenticate`.

**To see how a Claude client behaves without a tunnel, use Claude Code.** It connects straight to `localhost`:

```bash
claude mcp add --transport http authtest http://localhost:3000/mcp
claude mcp list
claude -p "List the products from the authtest server." --allowedTools mcp__authtest__list_products
claude mcp remove authtest
```

The list reports `✔ Connected` with no sign-in. The `claude -p` command sends one prompt and prints the answer, here the products, with no sign-in prompt.

**To see the sign-in prompt itself, use a custom connector in Claude.** A correct setup shows no prompt when you ask for products. Asking for your orders brings up the inline **Connect** card, and the same call completes after you authenticate. This method requires a public HTTPS tunnel, such as `ngrok http 3000` or `cloudflared tunnel --url http://localhost:3000`, because Claude reaches custom connectors from Anthropic's infrastructure. The tunnel makes your local server public, and in the example Express server `/authorize`, `/token` and `isTokenValid()` are stubs that treat anyone as signed in. Run the tunnel only while testing.